Class 3, leading-zero loss, in the `data-consolidate` skill of Claude for Manufacturing covers keys like `00451` that became `451` because a system exported to CSV and a spreadsheet stripped the zeros on open. It is an extremely common tooling artifact, not a data entry problem. Detection happens at rung 4 of the skill's normalization ladder, which tests whether a zero-padded variant of the short key exists on the other side. The skill does not pad blindly. Its fix restores the padding to the source-of-truth width and reports the width used.